Freelance web developer Hana has avoided letting Claude Code work on its own with a reviewer watching, because she pictures a gatekeeper that halts at every package install and every edited file.

Auto mode in Claude Code is less strict about routine work than she fears. Auto is the hands-off permission mode, in which a separate classifier model reviews most actions before they run and looks for moves that escalate beyond the request. Everyday work is waved through, including local edits in her project, installing dependencies from her lock file, and read-only requests. So Claude can edit a client's storefront code and install the locked packages without being held up. Hana cycles to auto with shift-tab. Because auto mode's guardrails are still evolving, the docs hold the current block and allow lists.